**Do I need another tool to filter `ant` list output down to one ID?**

*I know my Claude Managed Agents resources by name, but commands want IDs. I was about to pipe the list output into a separate parser.*

The `ant` CLI can do the lookup itself. Add `--format raw --transform 'data.#(name=="<name>").id' --raw-output` to a list command, with your resource's name in place of `<name>`. The self-hosted quickstart uses the pattern twice:

```bash
AGENT_ID=$(ant beta:agents list --format raw \
  --transform 'data.#(name=="Quickstart agent").id' --raw-output)
ENVIRONMENT_ID=$(ant beta:environments list --format raw \
  --transform 'data.#(name=="compose-sandbox").id' --raw-output)
```

The first command finds the agent called `Quickstart agent`. The second finds `compose-sandbox`, which is the name the Docker Compose stack gives its environment.